Before relying on automatic clearing of tool results or thinking blocks, a developer can check the model ID. Two Haiku IDs qualify, `claude-haiku-4-5-20251001` and `claude-haiku-5-5`. Four Sonnet IDs do: `claude-sonnet-4-6`, `claude-sonnet-5`, `claude-sonnet-5-5` and `claude-sonnet-5-6`. Opus contributes seven: `claude-opus-4-5-20251101`, `claude-opus-4-6`, `claude-opus-4-7`, `claude-opus-4-8`, `claude-opus-5`, `claude-opus-5-5` and `claude-opus-5-6`. Mythos adds `claude-mythos-preview`, `claude-mythos-5`, `claude-mythos-5-1` and `claude-mythos-5-2`, and Fable adds `claude-fable-5`, `claude-fable-5-1` and `claude-fable-5-2`. Together these are the supported models for context editing, a beta feature of Claude Platform.